Before each job, a ski resort's snow-report agent ran a home-made script that made a folder and fetched the saved notes into it, and a second script wiped the folder afterwards. The developer suspects both scripts are unnecessary.

They are. With Claude Managed Agents in a self-hosted environment, the SDK worker `EnvironmentWorker` (Python, TypeScript or Go) owns each memory store directory from start to finish. When it claims a work item whose session has stores attached, it creates the directory under `/mnt/memory/` and downloads the store, authenticating with the work item's per-session `secret`. At session end it removes the directory.

The setup script is also harmful, since the worker refuses the work item if something already exists at the store's path. The `ant` CLI worker and the C#, Java, PHP, Ruby and Rust SDKs don't mount stores, nor do Claude Platform on AWS or Claude Models on Google Cloud (Anthropic managed) offer this.